`supplier-escape-to-alternate-source`, a skill in the Claude for Manufacturing plugin that chains `ncr-writeup`, `root-cause-capa` and `supplier-quote-request`, gives Claude three handling rules drawn from the plugin's `shared/replies.md`. A record handed to another skill is saved and summarised, never pasted as raw YAML. Memory blocks are written where the plant's memory lives. The name recorded on an approval is asked for and never taken from the account.